**The agent toolset function in three SDKs**

`beta_agent_toolset_20260401(env)` in Python, `betaAgentToolset20260401(ctx)` in TypeScript and `agenttoolset.BetaAgentToolset20260401(env)` in Go are one function under three names. Its argument is an `AgentToolContext`, the object that defines the working directory and path policy for tool calls on a self-hosted Claude Managed Agents (beta) worker. Its result is the set of standard tool implementations: `bash`, `read`, `write`, `edit`, `glob` and `grep`.

```python
tools = beta_agent_toolset_20260401(env)  # env is an AgentToolContext
```